Opening a presentation with its main point, previewing the parts in an executive summary, working through each part, and ending on a conclusion is called the pyramid structure. That conclusion usually carries next steps acting on what was found. This ordering is described as a common structure in `skills/pptx/SKILL.md`, the instruction file of Anthropic's pptx skill for Claude in the anthropics/skills repository. The same file limits each slide to a single message, which lets the deck move through one theme and one message at a time.